# Code review: image preparation for click coordinates with the Claude Messages API (Python)

The pull request sends Claude a screenshot to click on, a company logo and sometimes a PDF. It shrinks the screenshot before upload so the returned pixel coordinates match the file, and it defines:

```python
MAX_EDGE = 1568
MAX_TOKENS = 1568  # visual token budget

def image_block(data):
    return {
        "type": "image",
        "source": {"type": "base64", "media_type": "image/png", "data": data},
    }
```

**Comment 1: tie the limits to the resolution tier.** These constants are the standard-tier edge limit and visual token budget. A high-resolution-tier model needs 2576 and 4784. Check the configured model's tier first and choose the pair from that.

**Comment 2: make drift fail loudly.** If someone adds an image source or changes to a model on a different tier, the server may start resizing again with no warning. Add the optional `transformations` field:

```python
def image_block(data, oversized):
    return {
        "type": "image",
        "source": {"type": "base64", "media_type": "image/png", "data": data},
        "transformations": {"oversized_image": oversized},
    }
```

**Comment 3: choose the value image by image.** Every block is checked against its own setting alone. Pass `"error"` for the screenshot and `"downsize"` for the logo, and both can share a request. Leaving the field out, as the original code does, means `"downsize"`, which is automatic resizing.

**Comment 4: skip the padding follow-up.** The description proposes padding screenshots to a multiple of 28 pixels. Claude pads images itself, and padding never moves the coordinate origin, so send the resized image as it is.

**Comment 5: keep the field off `document` blocks.** That block type doesn't accept `transformations`; PDF pages are rasterized on the server at sizes we can't control. An image block nested in a document's content does take the field.